Accenture, BCG, Deloitte, Infosys and PwC are the services partners that Anthropic named in its announcement of the Claude Security public beta. Anthropic said these firms were working alongside enterprise security organizations to deploy Claude-integrated security solutions. The work covers vulnerability management, secure code review and incident response programs.